A bicycle retailer's internal tool began by listing Claude activity events. Its developer now wants it to list the company's groups and roles too, and hunts for a way to edit the existing key and tick one more permission.

No such edit exists. In the Claude Compliance API, a Compliance Access Key (`sk-ant-api01-...`) has scopes, the permissions that decide which endpoints it may call, and those scopes can't change after the key is created. Adding a scope means creating a new key.

The current key carries only `read:compliance_activities`, so the groups and roles endpoints return a 403 `permission_error` asking for `read:compliance_org_data` or `read:org_audit`. The developer creates a new Compliance Access Key with both `read:compliance_activities` and `read:compliance_org_data` selected, stores the secret carefully because it is shown in full only once, and switches the tool to the new key.